**Q: What are some good things to ask the Claude agent in an oncall-kit channel, and what should I read if I want more background?**

ONBOARD.md in Anthropic's oncall-kit suggests four questions to post in the channel:

```
@Claude what's the state of things — safe to merge?
@Claude what happened with <service> last week?
@Claude why did you page me last night?
@Claude what can you access from this channel?
```

For more depth, it points to three files in the repository. `README.md` explains how the setup was built and why. `ONCALL.md` holds the policy: thresholds, routing and escalation. `lessons.md` collects what the team has learned, with the newest entries first.